Workspaces, introduced in Anthropic's Developer Console on September 10, 2024, helped developers organize Claude API work around projects. Among the abilities they brought were grouping API keys and tracking usage by project. Anthropic explained the feature in a blog post at anthropic.com/news/workspaces, and the Developer Console itself was at console.anthropic.com.